Because an original test suite rarely runs on a new stack, a cross-stack rewrite such as COBOL to Java needs other proof that behavior is unchanged. Production traffic replay, differential testing of old against new, and a prod-parallel deployment carry most of that load. A same-stack bump such as C++11 to C++20 can instead build its certificate (the conditions each change must pass) around the existing tests. In both cases the original codebase is the reference for parity. Anthropic's "How to prepare for AI-driven code modernization projects" calls the first type a transform and the second an uplift.